**Q: Steps in Anthropic's single-agent research example?**

The illustrative research agent in Anthropic's guide to building effective AI agents goes through eight steps:

1. User query
2. Initial analysis
3. Skills in action
4. Task decomposition and planning
5. Parallel tool execution
6. Iterative analysis and refinement
7. Data synthesis and correlation
8. Result generation

The walkthrough is hypothetical. It starts with an employee asking about remote work productivity tools adopted by engineering teams and whether they correlate with internal productivity metrics. It ends with Claude, acting as the single agent, delivering consolidated results drawn from web research and internal database queries.